# Code review: reading an MCP `DiscoverResult`

This review covers plain Python code in a Model Context Protocol (MCP) client that targets specification version 2026-07-28. The variable `result` holds a parsed `DiscoverResult`, the object that a server returns for a `server/discover` request.

```python
version = "2026-07-28"
name = result["_meta"]["io.modelcontextprotocol/serverInfo"]["name"]
trusted = name == "ExampleServer"
has_tools = name == "ExampleServer"
guidance = result["instructions"]
```

**Line 1.** The code never looks at `supportedVersions`, the list of protocol versions that this server supports. The client should pick one entry from that list for its later requests.

**Line 2.** Servers SHOULD include `serverInfo`, which gives the server software's name and version. SHOULD is weaker than MUST, so the lookup needs to survive a missing key.

**Line 3.** Remove this check. The server reports `serverInfo` about itself and the protocol does not verify it. Clients SHOULD NOT rely on it for security decisions.

**Line 4.** Clients SHOULD NOT change their behavior based on `serverInfo`, which exists for display, logging and debugging. The `capabilities` field is where a server states what it supports, such as tools, resources and prompts.

**Line 5.** The `instructions` field is optional. When present, it carries natural-language guidance that tells an LLM how to use the server effectively.

The revised version:

```python
client_versions = ["2026-07-28"]
version = next((v for v in client_versions if v in result["supportedVersions"]), None)
info = result.get("_meta", {}).get("io.modelcontextprotocol/serverInfo", {})
print("Server:", info.get("name"), info.get("version"))  # display only
has_tools = "tools" in result["capabilities"]
guidance = result.get("instructions")
```